**Do older turns keep their cache markers? (Python)**

They do not. In a Claude conversation cached incrementally, previous user and assistant turns go out plain, and the API looks up the longest previously cached sequence of blocks by itself. With the Anthropic Python SDK:

```python
import anthropic

client = anthropic.Anthropic()

response = client.messages.create(
    model="claude-opus-5-6",
    max_tokens=1024,
    system=[
        {"type": "text", "text": "...long system prompt", "cache_control": {"type": "ephemeral"}}
    ],
    messages=[
        {"role": "user", "content": "Which planet is fourth from the Sun?"},
        {"role": "assistant", "content": "Mars is fourth from the Sun."},
        {
            "role": "user",
            "content": [
                {"type": "text", "text": "Tell me more about Mars.", "cache_control": {"type": "ephemeral"}}
            ],
        },
    ],
)
```

The two markers, one on the system text and one ending the newest user message, are explicit cache breakpoints.